**`\RuntimeException('Expected a text block in the response.')` as a PHP guard**

This exception stops PHP code before it decodes a Claude response that contains no text block. It follows `?? throw` after an `array_find()` over `$message->content`, whose callback checks each block with `instanceof \Anthropic\Messages\TextBlock`. With the Claude PHP SDK and structured outputs, the schema-constrained JSON is held in such a block, so the guard runs ahead of `json_decode()`.

```php
$textBlock = array_find($message->content, static fn ($block): bool => $block instanceof \Anthropic\Messages\TextBlock)
    ?? throw new \RuntimeException('Expected a text block in the response.');
```